**Q: Am I right that crm-autopilot's "happy path" for logging email is about more than finding the correct deal, and that the summary style counts too?**

You are. The log-email example in the crm-autopilot skill of Anthropic's small-business plugin names four things that make its HubSpot scenario the happy path:

- The contact has a single unambiguous deal association, so no fuzzy match is needed.
- The contact already exists, so there is no creation flow.
- The thread subject is descriptive and usable as-is for the activity title.
- The summary focuses on decisions and numbers rather than the full thread transcript.

The sample data illustrates the last point, reducing a three-message thread to "Sarah confirmed 50 seats at USD 360/seat (USD 18K). Signed SOW coming Friday."